**Writing several OAuth scopes in a vault credential (Managed Agents, Ruby SDK)**

How are `channels:read` and `chat:write` listed together for a Slack credential in a Claude Managed Agents vault (beta)? Ruby code joins them with a space into one string, `"channels:read chat:write"`, and assigns it to `scope`. The OAuth client identifier is handled as text too: `"1234567890.0987654321"` is a quoted string under `client_id`. Both keys belong in the `refresh` hash, which is nested in the `auth` hash of an `mcp_oauth` credential created with `client.beta.vaults.credentials.create`.

```ruby
{client_id: "1234567890.0987654321", scope: "channels:read chat:write"} # two keys of refresh
```